Fewer than 3 changeable parameters marks a research project as brittle, by the standard in Anthropic's bio-research plugin. To check, a scientist goes through system, question, tool, application, timeline and resources, noting the present and ideal status of each and marking Yes, No or Maybe on whether it could change should trouble arise. Adding up the Yes and Maybe marks gives a flexibility score. This table is the Parameter Flexibility Matrix, Phase 6 of the plugin's Parameter Fixation Strategy reference.